An assistant superintendent oversees a dozen buildings and wants teachers and staff under one roof for AI use, with one agreement to sign and one place to control who can do what. Scattered individual sign-ups make that hard to run.

Claude for Teachers for schools and districts, which Anthropic released on August 28, 2026, addresses this. School and district leaders can bring educators and staff into one centrally managed organization governed by a single set of K-12 Terms. The offering comes with enterprise features such as single sign-on, role-based access controls, and domain claiming. For the assistant superintendent, this means that staff across all of the district's schools belong to the same organization, and the same terms cover everyone in it.